# How to get past launch and restart refusals in Claude Code

When Claude Code won't restart, won't switch renderers, can't find a program, or rejects the `--desktop` flag, the message names the obstacle. Match your message to one of these steps.

1. **Look for background work.** `Can't restart while work is running in the background` means that Claude Code has declined the restart because something is still running. Changing the renderer is guarded by the same condition and produces `Cannot switch renderers while work is running in the background`. A separate message, `Cannot switch renderers in this session`, also refuses a renderer change, but it points at the session and doesn't mention background work.

2. **Look for a Remote Control connection.** A restart isn't possible while Remote Control is connected, and the message begins `Can't restart while Remote Control is connected`. To use the installed version, exit, start Claude Code again, and then enter:

   ```
   /resume
   ```

3. **Repair a missing executable.** `Command failed with ENOENT: <command>` shown with `Executable not found in $PATH` means that the program couldn't be located. Install it, or, if it is already installed, add its folder to your `PATH`. The fix has a second half: start Claude Code again from a shell that finds the program.

4. **Sign in before using `--desktop`.** That flag works only when you are signed in with a Claude account. Without that sign-in, Claude Code prints `--desktop requires signing in with a Claude account`.

Steps 2 and 3 both involve launching Claude Code afresh, for different reasons. Step 2 does it to pick up the installed version, and step 3 does it so that the missing program can be found.